# Which TRES Finance Onboarding Steps Does Your Entity Need?

The `tres-onboarding` skill, part of the TRES Finance plugin for Claude Code, runs eight steps in order, but the user may skip any step that is not relevant. Claude is told always to respect that choice and move to the next step. These questions cover the common cases.

**Does the entity have EVM wallets?** Step 3 uses `tres-asset-balance-validation` to compare TRES balances with DeBank for EVM wallets, then generates a discrepancy report for review with the user. Without EVM wallets, skip it.

**Are there reconciliation gaps?** Step 4 runs `tres-recon-gaps`, which retrieves and shows gap data and helps settle discrepancies between on-chain and book balances. If it finds no gaps, reconciliation completes quickly and the flow moves on.

**Are contacts needed right now?** Steps 6 and 7 export unidentified addresses and then import them as labeled contacts. With no present need for contacts, skip both. There is also a middle path. The Step 6 export must be filled in offline, so Claude offers to pause there and resume later; a user who wants to continue at once and label contacts afterwards goes straight on to Step 8.

**Do any wallets see high transaction volume?** Step 8, the last one, invokes `tres-rollup-rules`. A rollup rule consolidates small sub-transactions, such as gas fees and staking rewards, into cleaner aggregated entries on a daily or monthly basis. The skill helps find the high-volume wallets and create those rules. When no wallet needs them, the step is skipped.